**Can an MCP Core Maintainer vote run shorter than seven days?**

A Model Context Protocol (MCP) Core Maintainer vote normally stays open seven days, but one kind can be cut shorter and can be held even when the review window is closed. The primary release manager sets the earlier deadline and tells every eligible Core Maintainer both the deadline and why it was shortened. Passing still takes affirmative votes from over half of everyone eligible. This is the emergency vote used during hard freeze, the last month before a specification release, under SEP-3398, the process proposal accepted 2026-10-14.